From prompts to answers, an asynchronous Claude job in TypeScript passes through three stages in a fixed order: hand over the work, wait for it to finish, collect what came back. With the Message Batches API and `@anthropic-ai/sdk`, handing over is `client.messages.batches.create({ requests })`. Waiting means repeated calls to `client.messages.batches.retrieve(id)` until the batch's `processing_status` shows `"ended"`. Collecting is done through `client.messages.batches.results(id)`. The `id` in the last two calls comes from the batch object that the first call returns.